**I assumed Refresh in the MCP Inspector's Tasks tab would ask my server for all its tasks, and that a `tasks/result` call would follow completion. I see neither on my modern connection. Bug?**

Both observations are correct behavior for the modern era (MCP revision 2026-07-28). There is no `tasks/list` there, so the Inspector polls with `tasks/get` only, and **Refresh** re-polls the task handles that the client already knows about. It does not fetch a server-wide list.

The result needs no separate fetch either. A completed modern task inlines its result, and the full task object shows `resultType: complete`. The pattern you remember, with `tasks/list` filling the tab and a blocking `tasks/result` fetching the payload, applies to legacy-era connections.